**Get a version: checking a waiting plugin version**

The Claude Enterprise Plugins API looks up one plugin version with this endpoint:

```
GET /v1/organizations/plugins/{plugin_id}/versions/{version}
```

It is the place to inspect a waiting version, one that is stored but not served until its content scan allows it. The plugin object is unsuited to this: its `content_scan` does not describe the waiting version, and storing that version might not change its `updated_at`. The version to read is normally the newest one.